During long sessions, a sports analyst's desktop tool pulls video frames from coaching calls for review. After a while the window stutters, and leaving a call does not end cleanly.

For a Zoom Meeting SDK app on Electron, the Zoom plugin's troubleshooting guide in the anthropics/knowledge-work-plugins repository calls this raw data instability and offers three remedies. The first is to apply bounded queues, which hold only a limited number of items, together with worker separation, which moves the processing into separate workers. The second is conditional: if the renderer process or the main process saturates, the developer should reduce the frame sampling rate so that fewer frames are taken. The third concerns the exit path, where the guide says to ensure graceful unsubscription on leave or cleanup. For the analyst's tool, that means ending its raw data subscriptions properly whenever a call is left.